**`message.content` in an `AgentMessage` (Claude Managed Agents, Rust SDK)**

`message.content` holds the content blocks of an `AgentMessage(message)` event from a Claude Managed Agents (beta) session. Each block is a `BetaManagedAgentsAgentMessageContentBlock`. The `Text` variant has a `text` field with what the agent said. An `if let` inside the loop selects text blocks and passes over blocks of any other type.

```rust
use anthropic::types::beta::sessions::events::{
    BetaManagedAgentsAgentMessageContentBlock, BetaManagedAgentsStreamSessionEvents as Event,
};

if let Event::AgentMessage(message) = event {
    for block in message.content {
        if let BetaManagedAgentsAgentMessageContentBlock::Text(block) = block {
            println!("{}", block.text);
        }
    }
}
```